**Status codes that mean "no card" to the MCP Inspector**

Five HTTP statuses, `400`, `404`, `405`, `406` and `410`, tell the MCP Inspector web client (since 2.21.0) that a connected server simply doesn't publish a Server Card. Publishing this JSON description of a remote MCP server is not required, which is why those responses draw a neutral display and no warning. An error is reserved for two cases: some other status comes back, or the card arrives but fails validation. Both outcomes are displayed in the **Server Card** section of **Connection Info** on SSE and Streamable HTTP connections.